Tapping "Upgrade" on the "Get more Claude" card in the Settings of Claude for iOS is the third of five steps in subscribing, so two more follow it. Before the payment instructions, the user has to choose Claude Pro as the plan. That choice is made in the fourth step by tapping "Get Pro plan."